An artifact, in Claude Desktop on Claude for Government, is an interactive page that Claude writes and that the application displays on the user's device. The display happens outside the sandbox, the dedicated local virtual machine where shell commands and model-written code run for Cowork and for the file-analysis steps in Chat. Artifacts are available in both Chat, the mode for simple conversations, and Cowork, the mode for longer tasks with a local workspace folder.